The release workflow of the Claude Agent SDK for Python, a GitHub Actions workflow in `.github/workflows/publish.yml`, builds platform-specific wheels for macOS, Linux and Windows. Each wheel gets the Claude Code CLI version that was specified for the release bundled into it. The workflow also builds a source distribution and publishes all of these artifacts to PyPI.